The backend for a small neighborhood tool-lending app is Arjun's side project. He wants it set up on a remote machine as something he can switch on and off, and when it misbehaves he wants to read its logs without leaving his session with Claude.

Service tools make up the largest group in the Sprites plugin's MCP server, as listed in the Claude marketplace. The listing describes a Sprite as a hardware-isolated execution environment for arbitrary code, a persistent Linux computer. There are six service tools:

```
service_create
service_get
service_list
service_logs
service_start
service_stop
```

Matching names to Arjun's tasks, `service_create` fits the setup, `service_start` and `service_stop` fit switching it on and off, and `service_logs` fits troubleshooting. The remaining two, `service_get` and `service_list`, are named for retrieving one service and listing services.